**Does the Anthropic PHP SDK build a tool's schema from my class or my type hints, like the Java SDK does from a class?**

In PHP you write the schema out yourself as an array. The PHP SDK's tool runner, a beta helper that runs tools when Claude calls them, represents each tool as an `Anthropic\Lib\Tools\BetaRunnableTool`. The constructor takes two named arguments. `definition` is an array with `name`, `description` and `input_schema`, and `run` is the closure that executes the tool:

```php
use Anthropic\Lib\Tools\BetaRunnableTool;

$shout = new BetaRunnableTool(
    definition: [
        'name' => 'shout',
        'description' => 'Convert text to upper case.',
        'input_schema' => [
            'type' => 'object',
            'properties' => [
                'text' => ['type' => 'string', 'description' => 'Text to convert'],
            ],
            'required' => ['text'],
        ],
    ],
    run: fn (array $input): string => strtoupper($input['text']),
);
```

That one object pairs the JSON schema definition with the code that implements it.